**I'm porting an agent to Claude on Google Cloud's Agent Platform. It searches the web, edits files and runs shell commands. Which of Anthropic's tools come along?**

Claude Models on Google Cloud (Google managed) supports tool use, and the supported tools include:

- Bash tool
- Browser use tool
- Computer use tool
- Memory tool
- Text editor tool
- Web search tool

Your three jobs map to the web search tool, the text editor tool and the bash tool, so all of them carry over.

Watch for similar-sounding tools that don't. Web search is supported on this offering but web fetch is not, and the server-side code execution and advisor tools are also unsupported. The MCP connector and programmatic tool calling are unavailable there as well.